**Q: Research assistant on Claude: it mixes hits from our own index with live web content. What pieces do I need, and how do I keep junk out?**

For your index, pass the hits as search result content blocks, each carrying a source and a title. Claude cites them the same way it cites web search results.

Two server tools cover the web. The web search tool looks for current information, and the web fetch tool gets the full content of web pages and PDF documents at given URLs.

Junk control works at two points. Web domain restrictions are lists of allowed or blocked domains limiting which sites both tools can reach. With dynamic filtering, Claude writes and runs code that filters search results or fetched content before it reaches the context window.